A curated table can still carry an email address, so Anthropic's data team does not treat governed data as automatically free of personally identifiable information (PII). Its August 2026 account describes a process built on a data catalog with column-level lineage. New columns are scanned by Claude, which flags likely candidates for human review. A person records the classification in the column's metadata, and derived tables inherit the label through lineage. The warehouse's column-level access controls then hide labeled columns from accounts without PII clearance while leaving the table queryable, and one such account is the service account of Claude Tag, Anthropic's Slack analytics agent.